# Grouping database shortcuts under one label

A database administrator named Kofi has many single-file shortcuts in his Claude Code plugin, `my-plugin`. He has been prefixing file names by hand to keep the database ones together.

Those files are commands, Markdown files the user runs by name, and subdirectories give him the grouping. A file at `commands/<file>.md` becomes `/<plugin>:<file>`, and a subdirectory adds a segment to the name:

| File | Command |
|---|---|
| `commands/about.md` | `/my-plugin:about` |
| `commands/db/migrate.md` | `/my-plugin:db:migrate` |

Command files take the same frontmatter as skills, so a `description` works at the top:

```markdown
---
description: Summarize the repository
---

Summarize what this repository does in three sentences.
```

Kofi should keep in mind that commands are the older format. Skills, which are `SKILL.md` files under `skills/`, supersede them for new work.